**Not every credential survives the move to your own hosts**

The credentials that your application uses with Claude Managed Agents (beta), whether an API key, AWS credentials, or Google Cloud credentials, stay valid when tools move from Anthropic's container to infrastructure that you run. One other kind of credential feature does not make that move, because only cloud environments provide it. A self-hosted sandbox gives up environment variable credentials in vaults.